A list call like `client.messages.batches.list({ limit: 20 })` can be consumed in two ways in the Anthropic TypeScript SDK, since Claude API list methods return paginated results. Placed in a `for await ... of` loop, it yields items from every page and fetches further pages as needed. Awaited directly, it resolves to one page, with that page's items in `page.data`.

```typescript
// Every page
for await (const messageBatch of client.messages.batches.list({ limit: 20 })) {
  console.log(messageBatch);
}

// One page
const page = await client.messages.batches.list({ limit: 20 });
console.log(page.data);
```